To vet the addresses a model asks the browser to open, give the toolset a function that takes a context and a URL, returns nothing, and throws when the address is unacceptable. The exception is what refuses the `navigate` call. Without such a function, navigation addresses go unexamined. In the Anthropic TypeScript SDK, this `(ctx, url) => void` function is the `urlPolicy` option of the beta browser toolset (`browser_toolset_20260801`), passed when you construct your driver.